**Since the variable is called `HTTPS_PROXY`, the URL should begin with `https://`, right? I'm putting a Claude Enterprise MCP tunnel behind our corporate forward proxy, which also wants a login.**

Despite the name, the address starts with `http://`, as in `http://proxy.example.corp:3128`. Give it in `HTTPS_PROXY` to two parts of the tunnel stack: the setup component and the tunnel client.

Leave `HTTP_PROXY` unset. `NO_PROXY` isn't needed either, because only connections to Anthropic go through the forward proxy.

As for the login, when a forward proxy requires credentials, the preferred route is a rule on that proxy that lets the tunnel stack through without them. None of this applies to a network that has no forward proxy.